A product analyst is shown usage figures for a modernization tool and notices that failures look rare. He wonders whether he can treat that rate as the full picture.

The README of the Code Modernization plugin for Claude Code warns against it: its telemetry failure rates are "a floor, not a total." Two kinds of machine are invisible. One is a machine where the shell cannot start the plugin's hooks at all, for example Windows without Git Bash. The other is a machine that never starts a session with the plugin enabled. Neither sends anything, so whatever goes wrong there is never counted. The README advises reading the failure numbers next to install counts and Claude Code's own hook-failure events.